# Migration checklist: porting a resumable workload from `/v1/messages` to Message Batches

A product-description generator runs on the Claude API with `claude-sonnet-5-6` and Resumable Messages, the beta feature that lets a turn pause and continue later with a resumption token. The team wants new work to go through the Message Batches API. These items need review before the switch.

**1. Move the beta header to batch creation.** Create every batch with `resumption-2026-10-08`, including the later batches that continue paused turns. SDK users call the beta batch methods.

**2. Opt in request by request.** The setting belongs in the `params` of each request that you may want to resume:

```json
"resumption": {"type": "enabled"}
```

Enabling it doesn't guarantee a token. A request can still stop early with none, so keep a code path for that outcome.

**3. Delete the timeout override.** A batch request can't set `server_timeout_minutes` (`serverTimeoutMinutes` in Java and PHP, `ServerTimeoutMinutes` in C# and Go). When a batch request reaches the default server timeout, it might carry on running instead of stopping. If it does pause, resume it like any other pause.

**4. Drain in-flight turns where they are.** A turn that paused on `/v1/messages` should finish on `/v1/messages`. Carrying its token into a batch might fail with `resumption_token_unusable`, and the same risk applies in the other direction, from a batch to `/v1/messages`.

**5. Search for `fallbacks` and `speed`.** A turn that sets either field (`Fallbacks` and `Speed` in C# and Go) can't move to a batch. For these turns the move is ruled out, which is a firmer limit than the possible failure in item 4.